**Handoff note: the event sampler script**

You are inheriting a small diagnostic script built on the Anthropic TypeScript SDK. It opens a streaming request to the Claude API, logs the type of the first ten events, and stops.

```typescript
const client = new Anthropic();

const stream = await client.messages.create({
  max_tokens: 1024,
  messages: [{ role: "user", content: "Tell me about tides." }],
  model: "claude-opus-5-6",
  stream: true
});

let seen = 0;
for await (const messageStreamEvent of stream) {
  console.log(messageStreamEvent.type);
  seen += 1;
  if (seen === 10) {
    break;
  }
}
```

*How it streams.* Adding `stream: true` to an ordinary `client.messages.create` call makes the response arrive as Server-Sent Events (SSE), a sequence of events sent by the server. The `for await` loop receives them one at a time, and each has a `type`.

*How it stops.* The `break` does more than end the logging: exiting the loop this way cancels the stream. If you later need to cancel from somewhere else, such as a timer or a stop button handler, call `stream.controller.abort()` on the same object. These are the two ways to cancel a stream of this kind.

*Before you swap in your own key.* Check what kind of Claude API key you have. A personal key or service account key scoped to the organization needs a companion value, the workspace ID, sent in the request header named `anthropic-workspace-id`. The script as written sets no such header, so add it when you run with a key of that kind.